**New to the Claude API and adding a "summarize this chat" step. Is there anything to verify about the model or the chat's length first?**

Verify two things before sending an on-demand compaction request, the beta feature that returns a signed summary block in place of a reply.

First, model support. Call the Models API with the `compact-2026-09-04` beta header and read `capabilities.compaction` for your model (`Capabilities.Compaction` in C# and Go).

Second, size. The request sends the conversation as it stands, and that conversation must still fit the model's context window. Compaction therefore has to happen before the history grows past the window. Pick a token limit below the window's size and trigger the summary once the conversation passes it.